# Design Note: Services Still Using Retired Claude Models

**Context.** Several internal services depend on older Claude models. A model marked retired may still be offered on other cloud platforms, so each dependency needs a check of where it remains available.

**Remaining availability.**

- Claude Opus 4.1 remains on Claude Models on Google Cloud (Google managed) and on Bedrock.
- Claude Opus 4 and Claude Sonnet 4 remain on Claude Models on Google Cloud (Google managed).
- Claude Sonnet 4.5 remains on Amazon Bedrock (`bedrock-runtime`).

**Anthropic's listed rates,** in USD per million tokens. Cache writes store a prompt prefix in the prompt cache; cache hits read it.

| Models | Input | 5-minute write | 1-hour write | Cache hit | Output |
| :-- | :-- | :-- | :-- | :-- | :-- |
| Opus 4.1, Opus 4 | $15 | $18.75 | $30 | $1.50 | $75 |
| Opus 5, 4.8, 4.7, 4.6, 4.5 | $5 | $6.25 | $10 | $0.50 | $25 |
| Sonnet 4.6, 4.5, 4 | $3 | $3.75 | $6 | $0.30 | $15 |

Bedrock and Claude Models on Google Cloud (Google managed) are partner-operated: the cloud provider sends the invoice and publishes the official pricing for its platform.

**Observations.** At Anthropic's listed rates, Claude Opus 4.5 through Claude Opus 5 cost one third of Claude Opus 4.1 per token in all five categories. The Sonnet case is flat, since Claude Sonnet 4.6, which is not marked retired, lists the same per-token prices as Sonnet 4.5 and Sonnet 4.

**Decision.** The Opus 4 and Opus 4.1 services migrate first, because their rate gap is the largest.